# Questions and Answers: Google Calendar Approvals and Reads in Claude

These answers concern the Google Calendar connector, which lets Claude read your schedule and change events.

**I'm on a Team plan and can't pick some approval options. Why?**
On Team and Enterprise plans, an Owner or Primary Owner can limit the approval choices available for the connector.

**I set a tool to Always allow, yet Claude asked before changing an event. Is that expected?**
It can be. **Always allow** is a tool permission that normally lets Claude use the tool without asking. On Team and Enterprise plans, Claude can still ask before it makes a change, both at **Always allow** and in the **Auto** permission mode.

**If I select Allow once, have I approved future changes?**
No. **Allow once** covers only the change described in the request, so read that request first. Claude asks again next time.

**My conversation has no Permission mode. What decides whether Claude asks?**
Where the message box shows **Chat** and **Cowork**, conversations started in **Chat** lack that setting. Claude goes by the connector's **Tool permissions** in those conversations.

**Does Claude look at my calendar when I haven't asked about it?**
Ordinarily Claude reads it only when your request calls for it. Claude Duet is one exception, because it checks your connected apps every few hours. Claude Meetings (beta) is the other: it uses the same Google Calendar connection and works differently.